**Q: I typed `PreviousMessageId` while wiring up cache diagnostics for Claude in C#, and now I doubt both the casing and where it belongs. Help?**

The property ends in a capital `ID`, and it is set inside the `Diagnostics` object instead of directly on the request. The Claude API C# SDK form is:

```csharp
Diagnostics = new() { PreviousMessageID = ... }
```

Replace the dots with your value. Cache diagnostics is a non-beta feature, so use `client.Messages.*` together with the `MessageCreateParams` from `Anthropic.Models.Messages`. Two other types accompany the feature: `CacheControlEphemeral` and `ContentBlockParam`. Neither has a `Beta` prefix, which matches the non-beta endpoint that the request is sent to.